**Walk me through what gets checked when my Claude Managed Agents agent fetches a URL and our org has its own fetch domain rules.**

Those rules live in the web fetch settings on the Claude Console's Capabilities page, and they apply to `web_fetch` in every session. With allowed or blocked domains set there, the requested URL must pass the organization's list and also the agent's per-tool list (`allowed_domains` or `blocked_domains` on its `web_fetch` entry). The same double test applies to any URL that a redirect leads to. A call for a URL that any of the lists excludes returns an error result to the agent.

If an administrator turns web fetch off, `web_fetch` calls return an error result too, and the session continues rather than ending.